**A manuscript editor that saves its chat to disk**

A novelist's editing tool writes the entire exchange with Claude to a local file after each reply, reloads it, and sends the whole thing again with the next chapter note. That bookkeeping exists because a Messages API loop must maintain the messages array and pass it back every turn.

Claude Managed Agents (beta, header `managed-agents-2026-04-01`) moves this job to the server. A session stores the history itself, so the tool sends only new events, such as a `user.message` with the latest note, and receives events back.

Server-side history means stored data. Sessions are stateful resources, and a transcript persists until the developer deletes it. Managed Agents is also not eligible for ZDR (zero data retention); the one exception is self-hosted Managed Agents under Legacy ZDR.